PR Steward, the Claude agent that pushes fixes to open GitHub pull requests for failing checks, merge conflicts, and review feedback, can be turned on only by someone with enough access in the Claude organization. That person needs either an Owner role or the Claude Ship Admin permission. PR Steward is in public beta, and the organization must be on a Team or Enterprise plan.